**I keep getting the URL wrong when I build requests for secrets in Claude Managed Agents. What's the rule for credential paths?**

Start every one of them with `/v1/vaults/{vault_id}/credentials`. In the Managed Agents API (beta), a credential is one individual secret, and it is stored inside a vault, the container for credentials that Anthropic manages on your behalf. The URL mirrors that nesting, so the parent vault's ID always comes first and anything about the credential follows it:

```
/v1/vaults/{vault_id}/credentials
/v1/vaults/{vault_id}/credentials/{credential_id}
/v1/vaults/{vault_id}/credentials/{credential_id}/archive
/v1/vaults/{vault_id}/credentials/{credential_id}/mcp_oauth_validate
```

When your code records a credential ID, record the vault ID beside it, because each of these paths needs the vault ID. Raw HTTP requests also carry `anthropic-beta: managed-agents-2026-04-01`.